Ingrid owns her logistics company's Claude Enterprise organization. She set a connector's write tools to run without prompting, tested it herself, and saw no prompts. Her dispatchers still report being asked before every action.

The likely cause is a custom role. On Enterprise plans, a member's custom role can also limit connector permissions. Claude compares the role's permission with the organization-wide action restriction set on the connector's Tools tab and applies the stricter one, so "Always allow" at the organization level doesn't raise members above a role set to "Always ask". These role limits apply only to members whose role is set to "Custom," which means an Owner or Admin testing with their own account may not see what those members see. Ingrid should check the connector permissions in the dispatchers' custom role.